A new analytics team at Ingrid's company has its own workspace and wants the same approved access from Anthropic that other teams use. Ingrid, the organization Admin, can see that the workspace is flagged but is unsure where to act on it.

In the Claude Console, a workspace gains access to a program (the access Anthropic issues to an approved organization) by meeting the program's requirements. Ingrid takes these steps:

1. Open the workspace.
2. Select "Manage," then "Programs."
3. Check the Qualifications panel for the unmet requirement.
4. Fix that requirement. For the Cyber Verification Program, this means turning on data retention under Manage, then Privacy controls.
5. Select "Rerun."

The program then shows Active for the workspace, and it applies to the analytics team's API traffic from there.